**Q: What are the possible causes when Claude Tag signs in to our AWS role fine but the request still comes back `injection failed`?**

In that situation Agent Proxy, which signs Claude's AWS requests with the role's credentials, couldn't sign the request. With a federated AWS role connection there are four causes, and the rest of the HTTP 502 `injection failed` reason says which one applies:

* A hostname with no usable region.
* A public AWS page, such as `checkip.amazonaws.com`.
* A large request (a body over 1 MB) to a service other than S3 with no content hash.
* An S3 upload with signed chunks.

Read the wording with some care: for a public AWS page, the reason text can say that the hostname has no region.